`documents`, in a Glean `/rest/api/v1/getdocuments` response, is an object keyed by the requested id or url. Each value is the Document object directly, with no wrapper:

```json
{"id": "...", "title": "...", "url": "...", "datasource": "...", "docType": "...",
 "content": {"fullTextList": ["...", "..."]}, "metadata": {...}}
```

If the document is missing or not visible to the caller, the value is an error entry instead, and its `error` is a plain string:

```json
{"error": "Document not found"}
```

Both shapes appear in the enterprise-search skill's API reference.